**Q: I've configured `--hold-idle-file` on a Claude Code self-hosted runner so idle sessions wait for their background jobs. How do I know it's actually working?**

Watch the runner's log. When a session's idle time runs out, an active hold produces the message `idle release held`. While the processes run, also check that the hold file's modification time stays under three minutes old.

If the message never appears, find the `watchdog config` line that the runner logs at startup and read its `leftover-hold=` value. It shows the file and the cap in use, or explains why nothing is held. One known cause is a `--max-hold-min` that isn't above `--release-idle-session-min`. Holds require Claude Code v2.1.311 or later, and self-hosted environments are in public beta on Team and Enterprise plans.